Filling in a gateway address does nothing by itself on a self-hosted Claude Managed Agents server. The settings for a model gateway, your own service that receives model calls, count only once `inference.provider` is `gateway`. At that point you must supply where calls go (`inference.gateway.url`), which request format the gateway accepts (`inference.gateway.format`), how model IDs translate (`inference.gateway.model_map`), and where the credential comes from (`inference.credentials.supplier`). The server has no default value for any of the four.